A cookbook publisher's recipe-testing assistant has finished the autumn title. One editor wants to reread how a few conversions were decided, while another wants the failed trial runs gone. The developer assumes that one of the cleanup options is a safe, undoable "hide".

Neither is. Claude Managed Agents offers two operations for retiring a session (a running agent instance), and both are irreversible. Archiving keeps the session in place and makes it read-only, which suits the runs that the first editor wants to reread. It is not reversible, so it should wait until nobody intends to continue that conversation.

Deleting permanently removes the session along with its event history, its container and its checkpoints, which suits only the trial runs that no one will need again.

```sh
ant beta:sessions archive --session-id "$SID"
ant beta:sessions delete --session-id "$SID"
```